**I was told the idealista connection for Claude only covers Spain. My partner and I are looking at Portugal and maybe France, so is it useless to us?**

That is mistaken, since it covers more than Spain. According to idealista's listing in the Claude marketplace, connecting idealista with Claude gives you access to property listings in Spain, Italy, Portugal and France. France is marked as beta, while Portugal carries no such label. The listing describes this as the largest selection of property listings in those countries, which is idealista's own claim. It also says that the access includes photos, property descriptions and idealista maps, combined with Claude's conversational capabilities.